Reps are repeated runs of each eval case, and adding them is the cheapest way to bring down the noise floor (the half-width of the paired-difference 95% confidence interval) when comparing Claude API prompts or models. Paired designs make each rep go further. Adding cases comes next in order of cost. Since cases and reps act on the same noise, plan both numbers together at the moment the case set is sized, not afterward.